`environment_id` is the Claude Tag setting for the environment. While Claude Tag read-only mode is on, a person in claude.ai or Slack may change it for just one purpose: to start using a self-hosted runner pool or to stop using one. Any other manual change to `environment_id` is refused, even for an organization owner. Read-only mode works alongside the Claude Tag API, which is in beta and open to Claude Enterprise organizations only.